On a freshly built cluster, Omar sees that his agent sandboxes refuse to run. On an older cluster they start cleanly, and he has taken that as proof the older network is fully sealed.

Both observations involve one startup check in self-hosted Claude Managed Agents sandboxes installed on Kubernetes with the `cma-sandboxes` Helm chart. The sandbox's worker container checks at start that it cannot connect to the cloud metadata address or the cluster's API Service address, and it refuses to run when it can. On the new cluster, a refusal from this check means one of those addresses is reachable; the chart needs a CNI that enforces NetworkPolicy.

A clean start proves less than Omar assumed. The check covers only those addresses, not the control plane's own endpoint or any other range of his. Under `egress.mode: publicInternet`, those go in `egress.clusterCIDRs` when they fall outside the blocked private ranges.